Someone who wants to query contracts and work with them across the whole contract lifecycle, from inside Claude, can find an option for this in the Claude marketplace. Juro provides an MCP server that makes contract intelligence reachable directly from Claude, and the marketplace entry for that server is titled Juro contracts.